When an administrator already holds an ID such as `svac_01SDCCSbTxrXDpWc1phhtcfK` and wants to see the record of the non-human identity behind it, the Claude API request is a GET with that ID in the path:

```
GET /v1/organizations/service_accounts/svac_01SDCCSbTxrXDpWc1phhtcfK
```

This lookup of a single record is the Get Service Account endpoint, whose general form is `GET /v1/organizations/service_accounts/{service_account_id}`. An Admin API key will not work for it; the caller needs an OAuth access token scoped `org:admin`.